### `policyHelper` and Claude Desktop-only keys

`policyHelper`, the Claude Code setting that runs an executable to compute managed settings, can't deliver the keys that only Claude Desktop uses. Examples of such keys are `sshHostAllowlist` and `disableDesktopLocalSessions`. Claude Desktop reads them without running the helper, so a key that appears only in the helper's output looks unset to it. Put those keys in the MDM policy or managed settings file that names the helper.